When one turn contains several browser calls and the second of them changes the active tab, the report belongs on the second call's result rather than being saved for the last one. Tab-management calls (`new_tab`, `switch_tab`, `close_tab`, `list_tabs`) in the batch each need a report of their own on success, regardless of whether it repeats what a previous result in that turn said. In the browser use tool on the Claude API (`browser_toolset_20260801`), this per-result report is the `browser_state` block.